**Q: A new Claude model came out, and I figured it would work through our LLM gateway automatically. Why do developers who pick it in Claude Code get `There's an issue with the selected model`?**

The gateway hasn't kept up with the new model. It has to map each model name that Claude Code sends to an upstream model. Until it does, developers who select the new model see an error like that one, or a `Switched to` notice.

To fix it:

1. Add the model name to the gateway's routing configuration.
2. Re-run the routing check.
3. If you distribute `ANTHROPIC_MODEL` or the default-model variables, update the managed settings too.